A DeFi position token found both in TRES Finance and in DeBank has two things to report: that it belongs to a position, and how closely the amounts agree. It therefore gets a pair of badges, a purple one labelled `POSITION` and a second one giving the comparison result as `MATCH`, `MINOR` or `MAJOR`. The pairing applies only when a TRES match exists. This dual-badge rule belongs to the `tres-asset-balance-validation` skill in the TRES Finance plugin for Claude Code.